`mcp__workspace__bash` is the tool through which Claude runs shell commands in a Cowork session in the Claude Desktop app. It takes the place of Claude Code's built-in `Bash` tool there. Cowork also supplies a companion tool for web fetches, `mcp__workspace__web_fetch`. Both names follow the MCP tool pattern `mcp__<server>__<tool>`, with `workspace` in the server position.